**Minutes: latency search review for a Claude API chat workload** *(illustrative)*

**Item 1: a proposed winner.** One attendee nominated the configuration (model, effort and thinking setting, with its combination of changes) that had the shortest wait in the table. The group checked it against the three eligibility conditions of a measured latency search: clearing the quality bar, holding any limit on the second wait, which is the waiting time tracked beside the chosen metric, and sitting within the cost limit per task. It passed on quality and cost but broke the second-wait limit. *Outcome:* not eligible, so it cannot be either of the two results.

**Item 2: an unmeasured stack.** Another attendee suggested switching on the two strongest changes together on a different Claude model and reporting the summed savings. The group noted that both effects came from one model and are only estimates on another, and that a stack counts only after that exact configuration has been measured. *Outcome:* no summed figure is reported.

**Item 3: the message thread.** One of those two changes was a message thread, which stops re-sending the conversation. A thread excludes some other latency changes, and the second change turned out to be among them. *Outcome:* the two are tested in alternative combinations and never in the same one.

**Item 4: the write-up.** The report will show the fastest eligible configuration at no more than today's cost beside the fastest eligible one overall. It will recommend one of them and say what would change the choice. The workload's owner decides and may select another configuration.